The Zoom plugin's RTMS AI integration guide, in the anthropics/knowledge-work-plugins repository, includes a table titled "Free AI Model Considerations". It concerns free models reached through OpenRouter, namely Gemma, Qwen and DeepSeek, and it names three limitations: no image support, context limits and rate limiting. Each limitation is paired with an impact on an RTMS integration (screen shares can't be analyzed, long transcripts may fail, 429 errors may occur) and with a suggested solution.